An academic support coordinator at a law school is asked by students whether a certain Claude add-on covers both weekly class preparation and exam season. Before answering, he wants to know what it contains.

The Claude marketplace page for the Law Student plugin lists these skills under "What's included": bar-prep-questions, case-brief, cold-call-prep, cold-start-interview, customize and exam-forecast. Two of them concern class preparation, since case-brief briefs a case and cold-call-prep drills a professor's likely questions. Two concern tests: exam-forecast analyzes a professor's past exams, and bar-prep-questions supplies MBE or essay questions. The remaining pair handles setup, with cold-start-interview gathering information and materials about the student and customize changing the study profile afterward. The coordinator can tell students that the listed skills address both needs.